**We want to trial another model on a single Claude Managed Agents session from our Ruby app. Do I have to update the shared agent and then change it back?**

No update is needed. When you call `client.beta.sessions.create`, pass the `agent_with_overrides` form of the `agent` parameter. It lets a session replace the agent's `model`, `system_` (the system prompt) or `tools`, and the override holds for that one session only.

Compare that with `client.beta.agents.update`: an update that changes the agent creates a new version, since an agent is immutable per version. That route is for changes to the agent itself, while an override suits a one-off trial like yours. The override doesn't remove the need for an agent, because every session still requires one that was already created with `client.beta.agents.create()`.